"We don't even scan plugins, so why are we being warned about a scan?" asks an administrator at a sports-ticketing company. A plugin containing a large export of near-identical seat rows has picked up a warning during a repository check.

The check is marketplace validation in the Claude Enterprise Plugins API, and the warning code is `marketplace_sync_plugin_not_scannable`. It is validation's estimate that the plugin's files are too repetitive for the content scan. The report includes it whether or not the organization scans plugins. Being a warning, it does not turn `valid` to `false`.

The reverse inference is unsafe: a scan can end `errored` for a plugin that never received this warning. For repetitive content, the remedy is to remove or shorten the repetitive file, which is often a log or a data file, such as the seat export.